In a replay tool for a game studio's cloud Cowork sessions, an answer occasionally appears above the question that prompted it. The developer loads messages into a database and displays them sorted by time. They come from the Compliance API's remote session messages endpoint (`/v1/compliance/apps/sessions/remote/{session_id}/messages`), offered to Claude Enterprise organizations.

The sort is causing the shuffle. A message's `created_at` value is a commit timestamp, and consecutive messages can share the same timestamp or be slightly inverted. The order to trust is the one the API returns, which is oldest first unless the request passes `order=desc`. The developer should stop re-sorting by `created_at` and preserve the returned sequence, for instance by saving each message's position in a column of his own while paging and ordering the display by that column.